Sofia freelances for two companies. Her saved Claude Code login belongs to the first one. For the second one's project she exports a token in her shell and starts a session. Midway through a refactor she types `/background`, and Claude Code refuses. Pressing ← is refused too.

Her two credentials explain it. Claude Code 2.1.337 (December 4, 2026) changed the ← key and the `/background` command to refuse a session under two conditions that hold together: the session uses `CLAUDE_CODE_OAUTH_TOKEN` taken from the shell, and the saved login belongs to another organization.

Sofia meets both. The shell variable carries the second company's token, while the login stored on her laptop is tied to the first company. The mismatch between the organizations is what she should look at, since her keyboard and terminal are working normally.